An engineer at a fitness company already receives live data from Zoom meetings. She now has to support webinars and Video SDK sessions, and she wonders which identifier to sign when opening each connection.

The zoom-rtms skill in the partner-built Zoom Plugin (anthropics/knowledge-work-plugins repository) gives the signature format for Zoom Realtime Media Streams (RTMS):

```
HMAC-SHA256(clientSecret, "clientId,meetingUuid,streamId")
```

According to the skill, this signature is required for both handshakes: the one on the signaling WebSocket, which handles control, and the one on the media WebSocket, which carries the data.

The middle value depends on the product. For Video SDK, `session_id` goes in place of `meetingUuid`. Webinars still use `meeting_uuid`, not `webinar_uuid`, so her webinar signatures use the same identifier field as her meeting signatures. The skill covers signature generation in `examples/manual-websocket.md`.